Suppose a product lead at a homework-help startup has both free and paying users. She wonders whether a single AI model should serve everyone, or whether a mix could keep the bill under control while features keep shipping.

Anthropic's customer story about Perplexity, the conversational answer engine, describes a company that chose the mix. According to that story, Perplexity employed three models from the Claude family: Claude 3.5 Sonnet, Claude 3 Opus and Claude 3 Haiku. Using several models let Perplexity optimize cost, performance and accuracy for its free users and its paid users alike. The story also says that the capabilities of these three models allowed Perplexity's team to add new features and functionality to the platform without compromising on cost.